**New to Claude Code here. I tried a background session and it said "Workspace not trusted". What do I do?**

You started or restarted the background session in a directory you haven't yet trusted. Claude Code asks for that approval through its workspace trust dialog, but the dialog couldn't be displayed this time, so the session wasn't started:

```text
Workspace not trusted. Run `claude` in /path/to/project once and accept the trust prompt, then retry.
```

Go to the directory your message names and launch Claude Code there:

```bash
cd /path/to/project
claude
```

Accept the trust dialog when it appears, then repeat the command that failed.